**Self-test with answers: Claude button colors, focus and policy**

These questions concern the button for sign-in with Claude and for Linked billing in Claude Platform OAuth. That service is in beta, so it is prerelease software that can change and might not be suitable for production use.

**1. An element has only the class `claude-button`. Which variable values apply?**
It is the light button, with these four values:

```css
--claude-button-fill: #FFFFFF;
--claude-button-fill-hover: #F5F4ED;
--claude-button-text: #141413;
--claude-button-border: #87867F;
```

**2. A color picker reads `#141413` from a Claude button at rest. Does that show which button it is?**
Not without knowing which part was sampled. The value colors the words of the light button and the background of the dark button.

**3. What colors appear around the light button when `:focus-visible` matches?**
The outline uses the text color, so it is `#141413`. It is 2 pixels thick and offset 2 pixels from the button. A `box-shadow` adds a 2-pixel ring in the fill color, which is `#FFFFFF` here.

**4. On the dark button, which of those two focus marks is `#141413`?**
The ring, because it takes the fill color, and the dark fill is `#141413`.

**5. A site's Claude button submits a form to the site's own route, and the site's Content Security Policy has a `form-action` directive. What must the directive include, and why?**
It must include `https://auth.claude.com`. The form's action is the application's route, but that route redirects to `https://auth.claude.com`.